`read:compliance_user_data` is the scope that a Compliance Access Key uses to retrieve transcripts of Cowork sessions started on claude.ai web or mobile through Anthropic's Compliance API. The key that a Claude Enterprise organization already has works for this, provided it carries that scope. Anthropic announced the capability in beta on August 3, 2026, covering these two endpoints:

```
GET /v1/compliance/apps/sessions/remote
GET /v1/compliance/apps/sessions/remote/{session_id}/messages
```